**`/reload-plugins` and `/reload-plugins --force` in Claude Code**

`/reload-plugins` applies pending plugin changes in a Claude Code session. Claude Code runs it for you when you close the `/plugin` panel with pending changes that you made in the panel. There is one exception: if the reload would invalidate the prompt cache, Claude Code shows a warning and keeps the changes pending. Adding `--force` applies them regardless:

```text
/reload-plugins --force
```